When a GoHighLevel visit has to be postponed, pushed back or called off, a user of the Appointment Booking for GoHighLevel plugin from the Claude marketplace can ask Claude to make the change. A check for a free time comes first, and the appointment is shifted or cancelled only once approval is given. The skill responsible is `move-or-cancel-appointment`.